Some edits to a live OAuth app's redirect list leave its status alone and ask for no domain proof. You can drop a URI that's no longer used, change the order of the entries, or add a local address on `localhost`, `127.0.0.1`, or `[::1]`. These are the exempt redirect URI changes in Sign in with Claude (beta). If Anthropic is already reviewing the app, even these need a homepage whose domain reads **Proven** in the Claude Console.